**Worked example: following up on last week's meetings with Claude and Google Workspace**

Consider a salesperson who has connected a Google account to the Claude apps through the Google Workspace integration that Anthropic announced on April 15, 2025. That launch added Gmail and Calendar alongside the Google Docs integration Claude already had. Because Claude can securely search emails, review documents and see calendar commitments, the salesperson does not upload files or explain the schedule again.

**The request.** The salesperson asks Claude to pull together the meeting notes from last week, pick out the action items in the follow-up email threads, and search relevant documents for more context.

**Checking the result.** Claude supplies inline citations, and the salesperson can use them to verify where each item came from and confirm that Claude is working from the most recent context.

**Adding Research.** For an upcoming client meeting, the salesperson toggles on Research, the feature that searches the web as well as work context. Anthropic's suggested sales use is a detailed briefing document built from correspondence history, calendar invitations with meeting notes, and the latest updates about the prospect's company. Anthropic says Research produces high-quality, comprehensive answers in minutes with easy-to-check citations, and it credits this balance of speed and quality with setting the feature apart.

**The same pattern in other teams.** Anthropic suggests that marketers can combine competitive intelligence from the web with product specs, positioning and strategy documents to write launch plans. Engineers can have Claude read design documents and system specifications next to external API documentation, implementation patterns and security best practices.